Deciding how to treat a declined request on Claude Platform starts with finding the advice that fits it. Anthropic organizes that advice by kind of refusal, so an application facing two refusals of different kinds has two entries to consult, one for each. The value that identifies the kind, and so tells the developer which entry applies, is the refusal category.